**Keeping local work when leaving Amazon Bedrock or another cloud provider**

An organization that runs Claude Desktop through a cloud provider, Amazon Bedrock for example, can switch to Claude Enterprise without users losing their local chats, sessions, projects, tasks, and skills. Two things have to happen in order. First, IT makes a configuration change. Second, each person signs in to Claude Enterprise on the computer they were already using, and that sign-in triggers the transfer of their earlier work. This process is the Claude Desktop migration from a cloud provider to Claude Enterprise.